An operations analyst is scripting the setup of a quarterly planning call. It has a known date, a known length and a short agenda, and she needs to know which fields carry each of those.

A Zoom meeting with a fixed date and time is a scheduled meeting, marked `"type": 2`. The example in the Zoom plugin, a partner-built Claude plugin in anthropics/knowledge-work-plugins, sends it to `POST https://api.zoom.us/v2/users/me/meetings` with `topic`, `start_time`, `duration`, `timezone`, `agenda` and `settings`. Here is its body, with `settings` shortened to one entry:

```json
{
  "topic": "Q1 Planning Meeting",
  "type": 2,
  "start_time": "2025-03-15T10:00:00Z",
  "duration": 60,
  "timezone": "America/New_York",
  "agenda": "Discuss Q1 goals and milestones",
  "settings": {
    "waiting_room": true
  }
}
```

The `start_time` is a timestamp string in the form shown, `duration` is a number, and `timezone` is a name such as `America/New_York`.